The maintainer of a comic-script writing tool wants a small shell helper that opens a Claude Managed Agents session stream and shows dialogue as it is being written. She knows the endpoint but is unsure how to spell the query string safely.

Live text comes from event deltas (beta), requested with the `event_deltas[]` query parameter. One safe spelling percent-encodes the brackets, writing `%5B%5D` for `[]`:

```text
GET /v1/sessions/{session_id}/events/stream?event_deltas%5B%5D=agent.message
```

Literal brackets are valid too. In a shell, though, `[]` is a glob pattern, so a URL that contains it needs quotes whenever the request is built there:

```bash
path='/v1/sessions/{session_id}/events/stream?event_deltas[]=agent.message'
```

Both forms ask this connection for previews of `agent.message`, the event that carries the agent's response text. The stream then emits an `event_start` and incremental `event_delta` events ahead of the buffered message.